Removing one of Anthropic's plugin catalogs from a Claude Team or Enterprise organization can be undone. The route back goes through **Add marketplace** in **Organization settings**. Where **Marketplaces** is its own page, **Add marketplace** is the first selection, and where it's a tab of **Plugins & skills**, select **Add** first. The next choice is **Browse Anthropic sources**, where selecting **Add** beside the removed source restores it to the organization.